Priya leads product for a meal-planning app. She has budget for a round of customer interviews and a large survey, but she doesn't know which to run first or what to do if the survey surprises her.

The synthesize-research skill, part of the product-management plugin in Anthropic's knowledge-work-plugins GitHub repository, describes a three-step "qual-quant feedback loop" that sets the order:

1. Qualitative methods come first. Interviews and observation reveal what is happening and why, and they generate hypotheses.
2. Quantitative validation follows. Surveys and analytics reveal how much and how many, testing those hypotheses at scale.
3. A qualitative deep-dive comes last, returning to qualitative methods to understand unexpected quantitative findings.

Following that loop, Priya interviews first, writes her survey to test what she heard, and returns to interviews if a survey result is unexpected.